Something has to drive an environment of type `self_hosted` in the Claude Managed Agents beta, and ready-made software exists for that role in the form of prebuilt workers. These workers come with environment variables, filesystem paths and options on the SDK helpers. On the command line, their flags belong to `ant beta:worker`.